**Q: I've been treating `updated_at` on an Anthropic telemetry destination as a "last activity" timestamp that moves whenever deliveries succeed or fail. Does it work that way?**

It doesn't. In the `anthropic_telemetry_destination` data source of Anthropic's Terraform provider, `updated_at` is the time of the last change to the destination's configuration or state. Changes to `delivery_health`, the most recent delivery results, don't change it. Three further rules apply. An update that sets a header value always changes `updated_at`, even when the value is the same as before. An update that changes the destination's workspace list changes it. Adding or removing a single workspace on that list doesn't change it.